Seametric Mobile Analytics is a plugin listed in the Claude marketplace. With it, a user can ask Claude questions about their mobile apps and games. The plugin is read-only: according to its listing, Seametric never changes campaigns, budgets, apps or store listings. It serves for looking at data about an app and leaves the app and its advertising as they are.